`kms:PutKeyPolicy`, together with `kms:CreateKey`, is required of the person who makes the AWS KMS key for Claude's customer-managed encryption keys (CMEK). The pair allows that person to create AWS KMS keys and set their key policies. The same person also needs one value from the Claude side, the Anthropic organization ID, supplied as the UUID without its `org_` prefix.